The `morning-plant-pulse` skill in Anthropic's Claude for Manufacturing plugin states that it is unverified whether an unattended, scheduled session can publish its dashboard. Accordingly, every run checks whether the `Artifact` and `ArtifactData` tools are available and switches to its fallback when they are absent. The skill also never claims that a scheduled run published.